**Q: Is it true that looking across several months of data helped the International Rescue Committee spot a respiratory illness surge?**

Yes. Multi-month trend analysis in the International Rescue Committee's Claude-built dashboards caught an early spike in respiratory infections, and that finding informed staffing and supply planning. Such analysis used to be impossible when data was reviewed one month at a time. The spike came in February 2026, with more than 25,000 pneumonia cases in a single month, and the team traced it to unusually warm, dusty harmattan winds arriving ahead of the usual seasonal peaks.